**Couldn't download Claude Code** and **Couldn't install Claude Code** are messages in Claude Desktop on third-party (3P) that point to a failed download of the Claude CLI binary, the agent helper. They appear when the device has no earlier version of the binary, and sessions in the Claude tab then fail to start. The same situation can instead show "Host Claude Code binary not available. Check that the download completed."